Three project ideas sit on a structural biologist's whiteboard. One is almost certain to work but dull, one would matter a great deal but may fail, and the third falls in between. She needs a consistent way to compare them.

The scientific-problem-selection skill in Anthropic's Bio-Research plugin (knowledge-work-plugins GitHub repository) evaluates research ideas on two axes. The X-axis is likelihood of success, and the Y-axis is impact if successful. Her safe idea would sit far to the right but low, and her ambitious idea would sit high but to the left. Those positions are not treated as final. The framework's component skills help move ideas rightward, making them more feasible, and upward, making them more impactful. She can therefore work on improving each idea along both axes as well as ranking the three.